**Q: I figured newer Claude models stay backward compatible with every old computer use tool version. Can I swap the model name and leave the tool definition alone?**

That assumption can break your integration. Some models accept only the `computer_toolset_20260801` toolset for computer use, and they answer a request that declares an earlier version with a 400 error. Claude Opus 5.5 on the Claude API is one of them: sending it `computer_20251124` or `computer_20250124` fails. For such a model, declare the toolset in `tools`:

```json
{"type": "computer_toolset_20260801"}
```

Migrate the rest of your integration too, since toolset calls arrive as `tool_use` blocks named after the member tool, with `"toolset_name": "computer"`. Before changing models, confirm which computer use tool versions the target model accepts on your platform.